**How would we find out that someone uploaded a file with sensitive data to Claude? Bonus points for catching prompt injection.**

Look at BigID and Akto, both of which integrate with the Claude Compliance API (available to Claude Enterprise plans and Claude Platform customers). BigID gives security teams visibility into every file shared with Claude and pinpoints which sensitive attributes are present the moment a risky file is uploaded.

Akto addresses your second wish. It gives visibility into Claude Enterprise chats, files, connectors and projects across AI agents, MCP servers and human users, and it detects prompt injection, sensitive-data exposure and policy violations. Conversation content such as chats, uploaded files and projects is what the API provides for Claude Enterprise; prompts and responses aren't available for Claude Platform.